Tomás, a freelance developer building an internal tool for a law-school library, planned to fetch more results the way he did with other services: by sending 2, then 3, then 4 as a page number. He was listing the library's Claude Tag Bundles through the Claude API.

The beta List Bundles endpoint, `GET /v1/organizations/claude_tag/bundles`, works differently. It uses cursor pagination, meaning each response hands back a marker for where to continue. The optional `page` query parameter is an opaque string cursor, not a counter. Tomás takes the `next_page` value from the previous response and sends it back unchanged:

```bash
curl "https://api.anthropic.com/v1/organizations/claude_tag/bundles?page=$NEXT_PAGE" \
    -H 'anthropic-version: 2026-10-21' \
    -H 'anthropic-beta: experimental-claude-tag-2026-10-21' \
    -H "Authorization: Bearer $ANTHROPIC_API_KEY"
```

His first request omits `page` altogether. He repeats the call with each new cursor until `next_page` comes back null.